Limiting interactions with possibly immunocompromised household contacts is one thing a trial may ask of participants. Another is avoiding strenuous exercise for a number of hours, set by the protocol writer, ahead of each blood collection for laboratory tests; reading, watching television and similar light recreation remain allowed. A third is going without nicotine-containing products, patches included, while in the clinical unit. All three appear as adaptable example wording in Section 5.3 of the NIH-FDA Phase 2/3 clinical trial protocol template, which ships with the clinical-trial-protocol skill in Anthropic's anthropics/healthcare repository.